**Q: Help, the agent I created through the Claude API yesterday is gone! I never deleted it, and now my list call doesn't show it. Did it get wiped?**

Check your workspace first. When an agent, session or file seems to disappear, the usual cause is a token scoped to a different workspace than the one that created it. A token from an interactive `ant auth login` covers at most one workspace, and the Claude API shows only that workspace's resources.

Anthropic's `ant` CLI prints the active workspace:

```sh
ant auth status
```

If it differs from where you created the agent, switch to a profile (a saved login) bound to the original workspace, using `ant profile activate <name>`, and list again.